An internal benchmarking script at a bicycle-parts retailer compares product blurbs written by different Claude models. The model names sit in a text file that a teammate updates by hand, and nobody is sure the file still reflects what is on offer.

Instead of trusting the file, the script can ask the Claude API. The Models API lists the available Claude models along with their details. It is a GET request against `https://api.anthropic.com`:

```
GET /v1/models
```

At the start of each run, the script calls this endpoint and builds its comparison list from the response. It then sends the blurb prompts to each chosen model through the Messages API (`POST /v1/messages`). The hand-edited file can be deleted, since the list of models now comes from the platform itself.